Only patent claims that a Contributor can license, and that their Contribution necessarily infringes alone or in combination with the Anthropic product it was submitted to (the "Work"), are licensed. For those claims, Anthropic and recipients of its distributed software may make, have made, use, offer to sell, sell, import, and otherwise transfer the Work on perpetual, worldwide, non-exclusive, no-charge, royalty-free terms. The grant is irrevocable apart from the exception written into the same clause, which is Section 3 of the Individual Contributor License Agreement v2.2 for Claude for Financial Advisors.